When a Claude Cowork task needs a website, for instance to read a page or fill out a form, the work happens in a side panel beside the task in Claude Desktop. The user sees Claude load the site, read it, click, type and complete form fields, all in one window. A link from the task transcript loads in this panel too. What appears there is Cowork's built-in browser, a browser included in the desktop app and rolling out gradually to Pro, Max, Team and owner-enabled Enterprise plans.